Before forwarding user-uploaded documents to Claude, a service has two properties to check in each PDF: whether it is locked with a password and whether it is encrypted. A file with either property falls outside what Claude accepts. Any standard PDF with neither property is acceptable in format, although size and page limits still apply to the request. This check corresponds to the format requirement of Claude's PDF support.